A paralegal doing a first pass on a SaaS agreement finds a sweeping exclusion of liability, a duty to cover the other side's losses even when it was careless, and a secrecy obligation with no end date. She wants to know which of these depend on where the contract is governed.

All three appear in the jurisdiction delta check of the saas-msa-review skill, in the commercial-legal plugin of Anthropic's claude-for-legal repository. That check compares playbook positions with the contract's actual governing law. The skill notes that EU and UK unfair contract terms rules (UCTA 1977, Consumer Rights Act 2015) constrain consumer liability exclusions, and that some US states limit excluding gross negligence or willful misconduct. It says some states void indemnification for the indemnitee's own negligence, and some jurisdictions limit "perpetual" confidentiality to a reasonable period. Each item is tagged `[jurisdiction — verify]` for an attorney to confirm.